**Q: I've been asked to get our brand into Claude Design. What are the steps, and who should help?**

You are setting up your organization's design system, which takes four steps:

1. Create your organization in Claude Design.
2. Go through the onboarding flow to the end.
3. Upload brand assets, such as codebases, slide decks, or other design references.
4. Check that the designs Claude generates are consistent with your brand.

As for people, Anthropic recommends bringing in designers from both brand design and product design. Working together, they can make sure the system captures your brand identity as well as your product UI patterns. Complete this work before opening Claude Design to the wider team.